**`cache_read_input_tokens` as the sign of a cache hit**

`cache_read_input_tokens`, part of the `usage` field in a Messages API response, counts the tokens that were read from the prompt cache. Any value above 0 means the turn read from the cache. Across a conversation where caching works, this count rises every turn while `cache_creation_input_tokens`, the number of tokens written, stays small. Example numbers for three turns:

| Turn | Read | Written | Not cached |
|---|---|---|---|
| 1 | 0 | 14,050 | 4 |
| 2 | 14,050 | 680 | 4 |
| 3 | 14,730 | 300 | 4 |